A Plugin's latest version and its served version need not be the same, and a Plugin lists the components it has. An excerpt of an example response from the Claude Plugins API shows both points:

```json
{
  "components": [
    {"description": "description", "name": "review-pr", "type": "skill"}
  ],
  "latest_version_id": "pluginver_01KaZmQpRsTuVwXyZ2b4c6d8",
  "served_version_id": "pluginver_01K9wPcHd4Rm2Tx8Vq6Ln3Sb",
  "served_version_pinned": true
}
```

Claude Enterprise organizations, other than those with HIPAA readiness enabled, read these fields by calling Get Plugin, `GET /v1/organizations/plugins/{plugin_id}`.